**`meeting.rtms_started`, `meeting.rtms_stopped` and their webinar counterparts**

`meeting.rtms_started` and `meeting.rtms_stopped` are the two RTMS events that a Zoom Marketplace General App selects in its event subscription. Zoom sends the first when an RTMS stream is ready for a meeting and the second when that stream ends. An app that uses webinars also selects `webinar.rtms_started` and `webinar.rtms_stopped`. The partner-built Zoom plugin in anthropics/knowledge-work-plugins lists all four in its RTMS webhooks reference, marking the webinar pair "(if using webinars)".